A researcher moves between two models in Claude Code during a working day. She wants a different point at which long conversations get compacted for each one, and she has been resetting the value by hand after every switch.

The `/autocompact` command sets the auto-compact window, and it now remembers the value separately for each model. Claude Code 2.1.288, released on October 2, 2026, changed `/autocompact` to save the auto-compact window per model, so that each model kept its own setting when the user switched.

She selects the first model and sets its window with `/autocompact`, then switches to the second model and sets its window the same way. From then on, switching back and forth leaves each model with the value she saved for it. A window saved while one model is selected belongs to that model. `claude --version` confirms whether she has 2.1.288 or later.